Internal tests at a garden center chain have gone well: the developer sends a question about rose pruning to the new Flask service and gets back an answer from Claude. The only way to try it, though, is a raw HTTP request, which no weekend gardener will type.

The chain has finished step one of integrating Claude into a support workflow, the API wrapper that turns chatbot code into an HTTP service. Step two is to build a web interface: a user-friendly web UI where customers interact with the Claude-powered agent.

If the chain also wants long plant-care answers to appear progressively, the replies are streamed with the Anthropic Streaming API and the web UI takes on part of the job. It handles incoming chunks of text and displays each as it arrives. The implementation also saves the full response for customers who leave and return.